Lucas already has a validator that signals bad input by failing, with no JSON output. He'd like to reuse it to stop faulty form answers on their way from Claude Code to an MCP server.

He can register it as an `ElicitationResult` hook, which runs after a user responds to an MCP server's request for input (an elicitation). Besides returning `"action": "decline"`, such a hook blocks the response in two other ways:

* Exiting with code 2. Claude Code ignores any `hookSpecificOutput` printed by the same hook.
* Printing a top-level `"decision": "block"`, which overrides an `action` in the same output.

Lucas only needs his validator to exit with code 2. If he prefers `decision`, the version matters: Claude Code ignored a top-level `decision` from `Elicitation` and `ElicitationResult` hooks from v2.1.105 until the fix in v2.1.284.